What happens if the model's output never conforms to the requested schema? With Claude Sonnet 5.6 and Claude Opus 5.6 the answer depends on the platform. Amazon Bedrock turns the failure into a 400 error. Otherwise the request succeeds at the HTTP level with a 200, and the signal sits in the response's `stop_reason` field, whose value is `"schema_enforcement_failed"`. An application that runs on Bedrock and on the Claude API needs to handle both outcomes.